**Which release of sarek does Anthropic's Bio-Research plugin target, and what should I do if I want a newer one?**

The nextflow-development skill in Anthropic's Bio-Research plugin, kept in the GitHub repository anthropics/knowledge-work-plugins, includes a reference file for nf-core/sarek, a variant-calling pipeline. That file is pinned to version 3.7.1, and its full example commands select the release with `-r 3.7.1`.

Before moving to a new version, the file advises two steps. First, check the sarek releases page at https://github.com/nf-core/sarek/releases for breaking changes. Second, update the version number in the commands so that they run the release you intend.